**One admin sees the attempt and another sees nothing**

Marco began connecting his game studio's cloud account on Friday and stopped partway. On Monday his fellow admin said that the account showed as not linked, while Marco's own laptop showed an attempt underway.

Both views are correct. Claude Platform's Verification Portal, where AWS accounts, Google Cloud projects and Azure subscriptions are linked, keeps an unfinished attempt only in the browser where it started. Other admins see the account as not linked until verification succeeds.

Marco should open the account from the **Linked accounts** page in that same browser and act on its status:

| Status | Button to click |
| --- | --- |
| **Waiting for verification** | **Continue verification** |
| **Verification failed** | **Retry verification** |

Under either status, the studio's account has not been linked yet.